Suppose one user of Claude Desktop on third-party (3P) finds that each new session fails, and that choosing a different model in the picker fixes it. A possible cause is that the gateway lists the default model but refuses it to that user. Being listed isn't the same as being allowed, so the administrator should check the model set in the `defaultModel` key (version 20.24353.0 or later, used with `inferenceModels` unset) and choose one that all users are permitted to use.